**What carries over between runs of a fan-out, and what doesn't**

Say a batch of eight parallel subtasks is cut short after five have finished. When Anthropic's orchestration mode example for the Claude API is launched again with the same prompts, those five come back from disk and three are computed. The reuse spans separate runs only: identical prompts queued in the same wave are not merged into one. Stored answers also stay in force until the file that holds them is removed, so deleting it is the way to start fresh. That file is the journal, a local JSON map from prompt hashes to subagent results.